**Q: What does the tax-prep skill in Anthropic's small-business plugin actually do?**

It prepares tax materials by running two other skills in order, as a two-link chain. The tax-prep skill is part of the small-business plugin in the GitHub repository anthropics/knowledge-work-plugins. The first link is `month-end-prep`, which confirms that the books are closed and reconciled. The second link is `tax-season-organizer`, which works from those closed numbers. Depending on the mode, it calculates the quarterly estimated payment, builds the year-end 1099-NEC list and accountant packet, or does both. Everything the chain produces is prep material for a CPA, and nothing is filed.